**Questions and answers: administering workspaces with the Zoom Rooms API**

These answers draw on the Workspaces tag in `rooms.md`, the Zoom Rooms API inventory of the partner-built Zoom plugin.

*How are workspaces created and maintained?* `POST /workspaces` creates one (`createWorkspace`) and `GET /workspaces` lists them (`listWorkspaces`). The path `/workspaces/{workspaceId}` takes GET for `getWorkspace`, PATCH for `updateWorkspace` and DELETE for `deleteWorkspace`.

*Where does a workspace's QR code come from?* The operation `getWorkspaceQRCode` returns it, at `GET /workspaces/{workspaceId}/qr_code`.

*Which method sets a desk assignment?* PUT does, on `/workspaces/{workspaceId}/assignment`, under the operation ID `setADeskAssignment`. The same path answers GET with the assignment and removes it on DELETE.

*Can hot desk usage be retrieved for a location?* Yes, `getHotDeskUsage` provides it through `GET /workspaces/usage`.

*How is a floor map replaced or removed?* One call, `POST /workspaces/floormap/files`, adds a floor map or updates it. A location's map is read with `GET /workspaces/locations/{locationId}/floor_map`. Deletion uses a path keyed by location: `DELETE /workspaces/{locationId}/background`.

*What changes workspace settings and photos?* Settings are updated by `updateWorkspaceSettings`, which is `PATCH /workspaces/settings`. Photos are added with POST and deleted with DELETE on `/workspaces/settings/photos`.

*Is the calendar free/busy event part of those settings?* It has a separate path that includes a user ID. On `/workspaces/users/{userId}/calendar/settings`, GET fetches the workspace calendar free/busy event and POST sets it.